The monthly spend cap of a Claude Platform organization counts Claude API usage paid for with the credits included in a Claude Max, Ultra, or Team plan. Credit-funded usage gets no exemption from the cap. More broadly, these credits don't change how rate limits and spend limits work, so an organization that has claimed them should plan its API traffic around those limits just as it would when paying with purchased credits.